**I'm new to SOX work. What are the stages of a Section 404 assessment, as Anthropic's audit-support skill lays them out?**

The audit-support skill in Anthropic's finance plugin explains that SOX Section 404 requires management to assess how effective its internal controls over financial reporting (ICFR) are, and it lists six steps. Scoping comes first and identifies significant accounts and relevant assertions. Risk assessment evaluates the risk of material misstatement in each significant account. Control identification documents the controls that address each risk. Testing covers the design and operating effectiveness of key controls. Evaluation determines whether deficiencies exist and how severe they are. Reporting documents the assessment and any material weaknesses.